**Giving Claude Code a shell on Windows**

If your work involves Bash-based scripts and tooling, the shell worth installing is Git for Windows, because it turns on the Bash tool in Claude Code. Get it from https://git-scm.com/downloads/win, pick "Add to PATH" in the setup, then restart the terminal. If PowerShell suits you, PowerShell 7 from https://aka.ms/powershell supplies `pwsh` instead. Installing one of these resolves the error "Claude Code on Windows requires either Git for Windows (for bash) or PowerShell", which appears when neither shell is found.